Priya, a backend developer, uses Claude Code every day and learned that her employer has terms with Anthropic under which prompts and outputs are not stored. She wondered whether her coding sessions fell under those terms or whether they covered only the company's own API integrations.

Those terms are a zero data retention (ZDR) agreement, and Claude Code can be covered in two ways. One is accessing Claude Code via the API with the company's Commercial organization API key. The other is using Claude Code on an Enterprise plan. If Priya signs in to Claude Code with a personal Claude Free, Pro or Max account instead, the ZDR agreement does not apply to that usage. ZDR itself still permits storage where needed to comply with law or combat misuse or harm, and Anthropic keeps User Safety classifier results.